**Q: Plan mode + write to a protected path in Claude Code: blocked, prompted, or what?**

There are three possible outcomes. Protected paths are the locations holding repository state and Claude's own configuration, such as `.git` or `.mcp.json`, and `plan` mode handles writes to them as follows:

1. In an interactive terminal session where bypass permissions are available, the write can be allowed.
2. Otherwise, if the auto mode classifier (the model that reviews actions in your place) reviews commands during planning, the write is routed to the classifier.
3. If the classifier doesn't review commands during planning, Claude Code prompts you.

The first case is limited to interactive terminals. Non-interactive runs with `-p`, Agent SDK sessions, and the VS Code extension's chat panel have no interactive terminal, so plan mode keeps its blocks there.